Gathering context and doing tedious tasks are the kinds of work people usually skip or put off, and a decision can end up resting on whichever few tabs happened to be open. Anthropic's product guide names a benefit for each case: hours returned to the user's week because Claude takes on that work, and decisions based on everything relevant. The guide attributes both benefits to Claude Cowork, a version of Claude that reads files and uses connected work apps.